Nobody has used the film-festival program assistant yet. It exists only on its developer's laptop, with no past Claude API responses to look back on, and she wants evidence that the long screening schedule at the top of each prompt is being reused cheaply.

Prompt caching is verified from usage numbers, not from reading code. When no usage history exists, she can generate the numbers herself with a cache probe: a scratch script, written for her own stack, that sends one representative request twice with byte-identical content. It prints `input_tokens`, `cache_creation_input_tokens`, `cache_read_input_tokens` and `output_tokens` for both requests, and exits non-zero if the second request's `cache_read_input_tokens` is zero.

The measurement has a price. Both requests spend real tokens, and the probe may execute the project's tools. It should run only once approved, and in a scratch environment if any tool in the request mutates state.